Yesterday Nadia, a platform engineer, fixed a refused IAM call in Claude Code's Bash sandbox. For AWS STS and IAM, the sandbox signs only `GetCallerIdentity` unless the STS or IAM host is added to the `injectHosts` list on the access key ID's `sandbox.credentials.envVars` entry. She added just the IAM host. Today, her commands to other AWS services have stopped working with that key.

The cause is how `injectHosts` behaves. The list doesn't extend the default, which is every allowed host. It replaces that default. With one entry, Nadia's list names only the IAM host.

She fixes it by also listing the other hosts that the access key needs, such as `*.amazonaws.com`. Where managed settings mask the access key ID, an admin needs to add the host instead.